**Q: When I remove a website password I saved in Claude, is every copy gone immediately?**

Not immediately. Anthropic backs up the database that holds saved logins so the data can be recovered after an outage. A password that was removed, replaced, or expired can remain in those backups for up to about three weeks. The backups are encrypted. The removal itself still deletes the password, site, and username from your saved logins and can't be undone. Saved logins are the feature that lets Claude sign in to websites for you when it uses its browser. They are in beta, with a gradual rollout on Pro, Max, and Ultra plans in the US.